**Q: I came across something called Tray.ai while browsing plugins for Claude. What is it, and what would I use it for?**

Tray.ai is a plugin listed in the Claude marketplace on claude.com, where its tagline reads "Automate 700+ apps & workflows with governance". It does two related things. It connects Claude to your applications, and it lets you build and automate workflows. The tagline names three parts of the offer: the 700+ apps it reaches, the workflows it automates, and governance, which the listing describes in terms of centralized management, audit trails and governance controls. The listing page includes an "Add to Claude" link.